**Q: Filling in an architecture sheet for Claude's MCP connector. What do I write under "platforms" and "data retention"?**

Under platforms, list four, each in beta:

- Claude API
- Claude Platform on AWS
- Claude Models on Google Cloud (Anthropic managed)
- Microsoft Foundry

Under data retention, write that the feature is not eligible for zero data retention (ZDR) and that data is retained according to standard policy.

If the sheet has a description line, the MCP connector is the feature that connects Messages API requests to remote Model Context Protocol (MCP) servers with no separate MCP client. Mark its overall status as beta too.